An accounts controller hears that an automated inventory agent sends notifications and worries about receiving every weekly report and reorder notice. In StockPilot, the inventory-agent workshop in Anthropic's cwc-workshops repository, the notify-templates skill keeps that from being the rule. Its routing table lists Finance with the word "only" and closes the entry with "Nothing routine."

Two conditions justify a message to Finance. The first is that the open-PO balance, meaning the total of open purchase orders, for one supplier would exceed $100k. The figure applies to a single supplier, and the wording is "would exceed". The second is that duplicate purchase orders are suspected.

Low-stock alerts, reorder recommendations, cycle-count adjustments and weekly reports go to the default `ops` channel. A single order over $25k is routed to the purchasing lead, so that threshold alone does not involve the controller.